**Is there an API for pulling our organization's Claude activity into our own tools?**

*Our security team keeps asking me whether they can get Claude events programmatically. We're on Claude Console, not Enterprise. Is that even possible for us?*

Yes. The Compliance API gives both Claude Enterprise and Claude Console customers programmatic access to their organization's Activity Feed, which is the list of activity events recorded for the organization. Being on Claude Console doesn't shut you out of the feed. The API is built for security, legal, and compliance teams, who use it for three jobs: auditing activity, retrieving or deleting content, and feeding events into downstream tooling. What a given caller can reach depends on the credential, and the content endpoints serve Claude Enterprise data only.